The playground skill's diff review template in anthropics/claude-plugins-official names five example topics. Git commit review covers a single commit diff with line comments. Pull request review covers multiple commits, with file-level and line-level comments. Code diff comparison shows before and after refactoring. Merge conflict resolution shows both versions with annotations. Code audit is a security review with findings per line.